**A failed image lookup and a client certificate**

For each supervisor to present a client certificate to a gateway with TLS enabled, three driver settings are required: `guest_tls_ca`, `guest_tls_cert` and `guest_tls_key`. For the sandbox image to be found, it is called `localhost/shs-openshell-policy:latest`, because an unqualified name as in `--from shs-openshell-policy` is looked up in OpenShell's community registry and the lookup fails. Both points came from running claude-quickstarts' openshell-policy reference on the docker driver of NVIDIA OpenShell 0.1.2.